About three hours passed between the first request and the merge of a Firecrawl support-tool change, with every step in a single Slack conversation. The feature was an admin-panel lookup of teams by slug, meaning a short text identifier, requested by Head of Support Engineering Micah Stairs. Testing by Gaurav Chadha, a Developer Support Engineer, turned up an edge case: generated default slugs also had to work. Claude revised the existing pull request to cover it, working through Claude Tag, Anthropic's agent for team channels.